**Generation time dominates our Claude API calls. Alternatives to paying for fast mode?**

Produce fewer output tokens. A task's wall-clock time is approximately:

```
task time = calls × time to first token + output tokens ÷ output speed + everything else
```

Fast mode costs money and acts on the middle term, the time spent generating. Cutting output tokens shrinks that same term with no added cost, and thinking tokens count toward the total whether or not they are displayed. "No added cost" refers only to dollars. Shorter output can change the answers, so it counts as a win only after your eval shows quality held and a measurement on your workload shows the wait fell.